A marketing agency closes out client work with a script that removes the client's project from its Claude Enterprise organization. One project held a recurring job that a strategist had scheduled in Cowork. The developer looks for a way to make the script remove that job too.

There is no such call. For a classic project, the kind that bundles chats and is reported with `is_coordinated` set to `false`, the Compliance API's Delete project endpoint leaves the project's Cowork scheduled tasks in place. No other Compliance API endpoint deletes them either.

The removal has to happen in claude.ai, where the user who owns a task can delete it. The practical design is a script that deletes the project through the API, paired with a manual step that asks the strategist to delete her scheduled task herself.